**Comparison: two ways of lowering project risk**

The risk assessment reference (Skill 2) in the scientific-problem-selection skill of Anthropic's bio-research plugin works through two example projects. Both have their risk reduced, but by different means. Risk is scored from 1 (very likely to hold) to 5 (very unlikely).

| | Enteroendocrine single-cell RNA-seq study | Bacterial therapy for chronic kidney disease |
|---|---|---|
| Narrowing to what is known | Study known but poorly characterized cells, lowering risk from 5 to 3 | Concentrate on the known lead toxins IS and PCS instead of discovering new ones |
| Added work | Spatial transcriptomics, for a validation checkpoint at 16 months | A parallel track that tests several toxin candidates |
| Structural change | Use liver instead of intestine, so validation takes 18 months rather than 30 | Design the study so that learning the toxin's identity is itself the outcome |

Both projects swap a discovery goal for known material. The enteroendocrine changes also bring validation sooner, while the kidney disease changes create more than one route to success.

Multiple paths to success is one of the skill's indicators that a project is in good shape. The others are that the highest-risk tests take place in the first 6 months, that clear plans exist in case key assumptions fail, that risk is spread across the timeline, and that the work tests assumptions rather than confirming hopes.

Side-by-side evaluation is itself something the skill recommends: assessing several projects in parallel and comparing their risk profiles leads to better choices. Those profiles are not fixed, since technical assumptions may improve as methods advance, and the skill asks that plans allow for this.